**Worked example: paging through 45 Bundle Targets with curl**

Suppose a Claude Tag Bundle is attached to 45 Slack channels that the organization owns. Each attachment is a Bundle Target, and the Claude API's beta List Bundle Targets endpoint returns them in pages.

At the default `limit` of 20, the job takes three requests. The first returns the 20 targets with the most recent `created_at` values, since results are sorted newest first:

```bash
curl https://api.anthropic.com/v1/organizations/claude_tag/bundles/$BUNDLE_ID/targets \
    -H 'anthropic-version: 2026-10-21' \
    -H 'anthropic-beta: experimental-claude-tag-2026-10-21' \
    -H "Authorization: Bearer $ANTHROPIC_API_KEY"
```

The response has two fields: `data`, the array of `BetaClaudeTagBundleTarget` objects on this page, and `next_page`, a string or null. Here `next_page` is a string because 25 targets remain. Save it as `NEXT_PAGE` and supply it through the optional `page` query parameter:

```bash
curl -G https://api.anthropic.com/v1/organizations/claude_tag/bundles/$BUNDLE_ID/targets \
    --data-urlencode "page=$NEXT_PAGE" \
    -H 'anthropic-version: 2026-10-21' \
    -H 'anthropic-beta: experimental-claude-tag-2026-10-21' \
    -H "Authorization: Bearer $ANTHROPIC_API_KEY"
```

That second request brings the next 20 targets and a new cursor. Repeating it with the new cursor yields the five oldest targets, and on this last page `next_page` is null, which is the signal to stop. The cursor is opaque, so a client copies it from the previous response and never builds one itself.

A larger page shortens the work. The optional `limit` parameter accepts values from 1 to 100, so appending `?limit=100` to the first URL fits all 45 targets into one response.